**Q: How long can an MCP tool call run in Claude Desktop if the admin never configured a timeout?**

For Claude Desktop on 3P (third-party deployments), the answer depends on where the call runs. When `mcpToolTimeoutSec`, the key for the per-call timeout (version 1.37937.0 and later), is unset, MCP tool calls time out after 180 seconds in the Claude tab and have no timeout in Code.

On the device, forms, approvals and transfers for servers in `managedMcpServers` do not count toward the limit, up to an hour a call. Calls to local servers that users added themselves also end after 30 minutes without progress. Setting the key changes the counting: forms, file approvals and transfers then count, and the limit applies in Code too.